Tim Novikoff, founder of the elementary-school AI tutoring platform Super Teacher, told a story in Anthropic's case study about an engineer who needed a spelling game similar to one he had built years earlier. "Instead of spending weeks coding from scratch, the engineer described what he needed to Claude. Within hours, the game was 80% complete," Novikoff said. He added that such acceleration lets the team focus on enhancing the educational experience rather than on basic implementation.